**Why did a cached 101,000-token conversation get written again in full?**

A request that reads no cached tokens and writes the entire prompt is what Anthropic recorded after a small system prompt edit. The addition was 25 tokens, and its position made no difference: front and end both lost the full prompt cache. This was measured October 20, 2026, on the Messages API with the 5-minute cache, automatic caching, and a cache breakpoint on the 20,000-token system prompt. Claude Haiku 5.5, Claude Sonnet 5.5, Claude Opus 5.5, and Claude Fable 5.1 all behaved alike, across two conversations per model.